Managing Android emulators and devices via ADB, and analyzing logcat output, are among the jobs a developer can hand to Claude in conversation. The tools named for ADB are `adb-device`, `adb-app`, `adb-logcat` and `adb-shell`, and the one named for emulators is `emulator-device`. All five ship in Replicant MCP, an Android MCP server offered as a Claude marketplace plugin.